**What a bucket check is allowed to touch**

Checking a customer-held Amazon S3 bucket for Enterprise Frontier Safeguards (EFS), whether by "Test setup" or by a later check, involves probe objects, the bucket's configuration and its KMS key. Probes live under `verify/*` and `safeguards-data/verify/*`, where `s3:PutObject`, `s3:GetObject`, `s3:GetObjectVersion`, `s3:DeleteObject`, `s3:DeleteObjectVersion` and version listing are permitted. Data-key generation and decryption work only via S3:

```hcl
Condition = { StringEquals = { "kms:ViaService" = local.s3_via_service } }
```

The Terraform setup file grants all of this, configuration reads included, to the verify role.